**Misleading versus noisy: two classes of eval defect**

Defects in an eval for a Claude API application differ in what they do to a conclusion. Some add noise or narrow how far the results generalise, yet leave the verdict standing. Others are likely to make the numbers actively misleading. A health audit reports the misleading class first and the noisy class second.

Seven defects belong to the first class:

1. Infrastructure errors are counted as failures.
2. "No answer" is treated as the same thing as "negative".
3. The ground truth is reachable.
4. Gold (reference) answers were derived from one of the models being compared.
5. The train/test split was chosen by score.
6. The noise floor exceeds the effect being sought.
7. The judge is non-deterministic.

The fifth item shows how such a defect misleads. Training cases picked for low baseline scores improve on a re-run by chance alone, through regression to the mean, so the train score rises while the held-out set stays flat. For the sixth, the noise floor of a pass-rate is roughly `1/sqrt(n·R)` for n cases and R repetitions, so 25 cases run twice give about ±14 points, enough to swamp a five-point gain.

Severity says little about repair cost. Re-drawing a split is a small edit, as are adding a `status` field, pinning a seed, normalising values before comparing them and randomising A/B. An auditor offers such fixes and makes them instead of only flagging the problem.

In either class, a finding needs a pointer that the owner can check: a file, a function, a case ID or a transcript line. A remark that some labels may be stale gives the owner nothing to act on.